**Decision guide: how far can Common Room attribution go for this question?**

The roi-attribution skill in the partner-built Common Room plugin asks Claude to measure a question before choosing how to answer it. The measurement is one `commonroom_query_analytics` call:

```
metrics: ["actions"]
```

It has no `groupBy`. Its filters describe the slice: `personaIds` or `memberIds` for the reps, `segmentIds` when the question concerns a play (a segment), and `repMetrics` for the action types. To count only certain destinations, Claude pairs `sepDestinations` with `repMetrics: ["recordsAddedToSep"]`.

**If the slice holds about 150 actions or fewer,** path A applies. It matches acted-on company domains to Salesforce accounts. Rows arrive 25 at a time under `groupBy: ["action"]`, because bigger pages overflow the response size, so 150 actions is 6 pages read by following `cursor` to the end.

**If the slice is larger,** Claude narrows it to one rep, one segment, one month or sequence destinations only, and tells the user what was excluded.

**If the user wants Common Room's share of all pipeline or won business,** path C applies. Monthly outcomes appear beside monthly activity under the label "correlation, not attribution". The activity figures count attempts, since they include failed and in-progress sends. A CRM lead-source field may be displayed as the customer's own channel label, but never as Common Room attribution. Claude also offers to run path A on the top play.

**If the user asks "is this play worth it",** the skill rules out a yes or no, because no control group exists. Claude instead says whether the evidence is thin or strong and names what would firm it up: contact-level matches, a second month, or a comparable play.